**Q: We're on Spring Boot 2.x. What did the code-modernization plugin find when it was tried on a Boot 3 upgrade?**

The trial of Anthropic's Claude Code plugin used Spring PetClinic (7 services), moving Spring Boot 2.6 to 3.3. Its delta catalog, the list of things the newer version breaks that this code uses, recorded 59 `javax` imports in 10 files to move, a request that answered 200 on 2.6 and 400 on 3.3 (verified by running both), a Hibernate 6 identifier check that came out safe, and a monitoring endpoint that Boot 3 dropped.

The pilot, the first small unit built end to end, stopped at the plan gate. The approved plan named a different first service, and the command enforced the plan.